**Decision Guide: When Someone Wants Claude Next to a Web Page**

A person who asks for Claude's help right where they are browsing is describing Claude in Chrome. Anthropic offers this product to put Claude inside the browser, where it works side by side with whatever page the person is on. The cases below match common requests to the product and to the relevant Claude Help Center article, five of which cover Claude in Chrome.

**"I want Claude with me while I'm on a web page."** Claude in Chrome fits this need, because working alongside any page in the browser is its purpose. The article to open first is "Get started with Claude in Chrome."

**"I have a question about permissions."** The topic has its own article, the "Claude in Chrome permissions guide."

**"How do I use Claude in my browser safely?"** The matching article is "Use Claude in Chrome safely."

**"I'm an administrator looking for controls over this product."** Administrators should read "Claude in Chrome admin controls."

**"Claude in Chrome isn't working as I expected."** Problems belong with "Claude in Chrome troubleshooting."

All five articles are grouped in the Help Center collection that carries the product's name, Claude in Chrome.